Which reasoning survives when a runner replies "make Sunday shorter"? The developer of a marathon-coaching app guesses that Claude Haiku 4.5 drops the oldest piece and holds on to the newest. The history looks like this, where each thinking block is reasoning Claude wrote before a step:

```text
User:      Plan my week.
Assistant: [thinking 1] [tool_use]
User:      [tool_result]
Assistant: [thinking 2] [text]
User:      [text]
```

Neither block survives by default. The runner's reply is a user message that isn't a tool result, and it removes all earlier thinking together: block 1, ahead of the `tool_use` that fetched training data, and block 2, ahead of the written plan. The prompt cache misses from block 1. Claude Sonnet 4.5, Claude Opus 4.1, Claude Opus 4 and Claude Sonnet 4 share this default on platforms that still serve them, and thinking block clearing is the way to change it.